**The system prompt note for each memory store mount**

The mount description is a short note that Claude Managed Agents automatically adds to the system prompt for every memory store mounted in a session's sandbox. A memory store is a beta feature holding text documents that persist across sessions. The note covers five things: the display name, the mount path, the access mode, the store's `description`, and any `instructions` set on the session resource. It tells the agent where to look for its memory.